**Filling in a model inventory entry for Claude Sonnet 5.6**

*I maintain our list of model dependencies. Need lifecycle status and all key dates for `claude-sonnet-5-6`, please.*

Claude Sonnet 5.6 was released on December 21, 2026, with the status Active (latest). Its retirement will come no sooner than December 21, 2027. Record that date as the earliest possible retirement, since it is a lower bound and not a scheduled shutdown day.

Two cutoffs belong in the entry as well, and for this model they coincide. The training data cutoff is October 2026. The reliable knowledge cutoff, meaning the date through which the model's knowledge is most extensive and reliable, is also October 2026.